A plain-function input check is an ordinary Python function that you call before starting `ClaudeSDKClient` in the Claude Agent SDK. It can be a better choice than the `UserPromptSubmit` hook, which also blocks prompts before they reach Claude, for two reasons. First, you control the rejection message, whereas a blocking hook left `ResultMessage.result` empty as of March 9, 2026. Second, the guardrail logic remains visible in the run function and is not registered on the `ClaudeAgentOptions` object.